**Q: We hire in bursts, and I'm the one who gets asked to set up new people with Claude. Can I add seats and onboard them myself?**

If you are an admin, you can, through the feature Anthropic calls self-serve seat management. It was announced for Claude business plans on August 20, 2025, and it is included in both the Team and Enterprise plans. It lets admins do three things through the admin panel: purchase new seats, directly manage seat allocation, and provision users. Admins also choose whether each person gets a standard seat or a premium seat, the latter including more usage and access to Claude Code, Anthropic's coding agent.